**Stalled MCP tunnel rollout: `Pending`, not Ready, or an unfamiliar status**

*Helm rollout of a Claude Enterprise MCP tunnel won't complete, and nothing is crashing. What are the fixes when the new pod is `Pending`, or `Running` without becoming Ready? And for a status I don't recognize?*

`Pending` calls for a check on cluster room: a rollout adds a pod, and the cluster needs space for it.

A pod that is `Running` and not Ready needs two checks, and you should do both. Troubleshoot the tunnel client's connection with its `doctor` command, and find out whether the tunnel is at capacity.

For a status that has no specific fix of its own, describe the pod:

```bash
kubectl -n mcp-tunnel describe pod <pod>
```

Correct what the output names, and then apply the change.